**Q: I hooked up an MCP server that offers skills, and Claude Code lists them with a prefix. My own skills still have their old names, right?**

Yes. Claude Code 2.1.332 added skills from MCP servers as a beta feature, and the prefix applies to those skills. Each one shows in the `/` menu in the form `server:skill`, with the MCP server's name before the colon and the skill's name after it. Other skills keep their names, so the entries that were already in your `/` menu read the same as before. The changelog for 2.1.332 marks the feature as beta.